# Choosing how to stop or hide Claude's monthly recap

The monthly recap is Claude's Reflect page, a look back at your topics and activity on Free, Pro, Max and Ultra plans. Eligible accounts have it by default when memory is on, and it has no switch of its own. The right action depends on what you want to happen.

**You want no recap to be created, but you want to keep memory.** Leave the page unopened. Claude generates a recap only when you open it, through "View" under **Reflect** in **Settings > Wellbeing**, or through **Settings > Reflect** in the older layout.

**You want the feature disabled.** Turn off **Generate memory from chats** in **Settings > Your Claude**, which is Settings > Memory in the older layout. The recap follows that setting, so it is enabled whenever the memory setting is on. Your chat history is unaffected. So are any break reminders and quiet hours you already set in **Settings > Wellbeing** (**Settings > Time and focus** in the older layout). The time you have Claude open continues to be recorded.

**You want existing recaps gone.** Turning memory off will not achieve this, because stored recaps are hidden and kept. Use "Delete stored reflections" on the Reflect page, which works whether memory is on or off. The deletion can't be undone, and in some cases a recap can stay stored for longer.

**You want to read an old recap.** Look in your data export, which holds saved recaps of earlier months and those hidden while memory is off. Recaps that you deleted are not in it. Exports can be made on the web or Claude Desktop.